The maintainer of an open-source charting library wants a pull request that fixes legend overlap. She is tired of reading each attempt and typing "not yet, try again."

A pull request is a single deliverable that can be checked, like an artifact or a report. For such jobs, a Claude Managed Agents session should start with a `user.define_outcome` event instead of `user.message`. The event carries a rubric, a list of criteria. The harness grades each iteration against it, and the agent revises until the work passes. With the Python SDK:

```python
client.beta.sessions.events.send(
    session_id=session.id,
    events=[{
        "type": "user.define_outcome",
        "description": "Open a PR that fixes legend overlap",
        "rubric": {"type": "text", "content": "- The legend no longer covers plotted data\n- No TODOs remain"},
    }],
)
```

The kickoff is one event or the other. She sends `user.define_outcome` alone and does not pair it with a `user.message`.